**A grant submitted a second time**

If the same signed JWT from a self-hosted Claude Managed Agents deployment reaches an authorization server twice, the second attempt must be turned away even though the signature still verifies. A grant that has expired, or one that isn't addressed to this server's issuer URL, gets refused too. For workload authorization grants, these outcomes come from per-request checks on three claims: `jti` for reuse, `exp` for expiry, and `aud` for the intended recipient.